Among its steps, the `expansion-update` skill in the employment-legal plugin of Anthropic's claude-for-legal repository tells Claude to look for late items on an international expansion tracker. An item counts as overdue when its due date has passed and its status is still `open` or `in-progress`. Each one is flagged with its name, due date and owner in this format:

```
⚠️ Overdue: [item] — was due [date], owner: [owner]
```